Microsoft Foundry exposes Claude models through Azure-native endpoints and authentication, under the name Claude in Microsoft Foundry. There are three ways to send it requests: one of Anthropic's client SDKs, direct HTTP calls made with a tool like cURL, or Anthropic's `ant` command-line tool. The 1M-token context window is among the Claude features available there.